A no-code automation builder lets customers choose a model from a dropdown. The developer wants to enable a "show step-by-step status" toggle only where it will work.

The toggle corresponds to progress updates, short notes that Claude writes between tool calls, shown on the Messages API by setting `thinking.display` to `"updates"`. The feature is in beta and supports these models:

- `claude-fable-5-2`, `claude-fable-5-1` and `claude-fable-5`
- `claude-mythos-5-2` and `claude-mythos-5-1`
- `claude-opus-5-6` and `claude-opus-5-5`
- `claude-sonnet-5-6` and `claude-sonnet-5-5`

Those nine IDs make up the allowlist for the toggle. When a customer picks one of them and switches it on, the backend adds the display setting, sends the `thinking-display-updates-2026-08-18` beta with each request, and renders every thinking block that has text as a status line.